Marta, a Salesforce admin at a software reseller, wants to try letting Claude read and work with CRM records, but her finance department hasn't yet approved any change to how the company is billed. She wonders whether she can start anyway.

The answer depends on which org she uses. Connecting Claude Desktop to Salesforce through the Salesforce plugin and Salesforce's hosted MCP server begins with preparing the org: registering Claude Desktop as an agent, copying its Consumer Key and activating the **Salesforce** MCP server. For a production org, Salesforce requires usage-based billing before that preparation. A sandbox org has no such requirement.

Marta can therefore prepare her sandbox now and run the trial there. The production org has to wait until usage-based billing is in place.